**Prompt edits and effort cuts compared: two levers, one yardstick**

Of the four stopping rules in an eval-driven search for a cheaper Claude configuration, two share a reference point. Prompt rounds and effort steps are both judged against the eval's noise band, meaning the spread in results that appears from run to run. The remaining two rules work differently: the walk over model and effort combinations ends itself, and the overall outcome is decided by the gates on the final joint confirm run.

| | Prompt rounds | Effort steps |
|---|---|---|
| Where the gains are | Rounds 1-2 | Each step down saves less than the last |
| Stop signal | Two consecutive variants fail to beat the incumbent beyond the noise band | Stop inside the noise band |
| Stated cap | About 3-4 rounds per model | The noise band is the limit |

For prompts, the incumbent is the best version so far, and a challenger counts as a win only when its margin exceeds the noise. Because the wins concentrate in the first two rounds, a long series of rewrites is not planned. The cap is counted per model.

Effort has a different problem. Going lower shrinks the saving at each step, and variance grows as it does. A developer who keeps descending is chasing a smaller benefit with results that scatter more widely, which is why the noise band marks the end of the descent.

These patterns reflect measurements on representative benchmark evals. They describe the shape to expect, and each team should confirm them on its own eval.